**I assumed Claude in GitLab could only open brand-new merge requests. I'm halfway through one and stuck on caching an API call. Can it help with work already in progress?**

It can work on an existing merge request (MR). With Claude Code GitLab CI/CD, which is in beta, you ask for implementation help right in the MR discussion. For your situation, a comment like this fits:

```text
@claude suggest a concrete approach to cache the results of this API call
```

Despite the word "suggest", the result includes code. Claude proposes changes, adds code with appropriate caching, and updates the MR you commented on. This assumes your project has mention-driven triggers set up, so that a comment containing `@claude` starts the Claude job in your pipeline.